**`joinMeeting` fails immediately (Zoom Meeting SDK, React Native)**

`joinMeeting` is the first call addressed in the React Native Meeting SDK troubleshooting guide that comes with the Zoom plugin for Claude, in Anthropic's knowledge-work-plugins repository. When the call fails immediately, the guide lists three checks:

- Validate the meeting number format and the password.
- Confirm that SDK initialization succeeded first.
- Check the validity window of the JWT (JSON Web Token).